A two-person advisory practice has no IT staff. The owner wants Claude set up for advisor work without installing each piece one at a time, and she only wants to hook up the systems her firm actually pays for: her custodian, her CRM and her meeting assistant.

Anthropic's Claude for Financial Advisors plugin fits this need. It bundles advisor skills and connectors into a single install. Connectors give Claude access to the firm's providers, and skills use that information for tasks such as meeting prep, portfolio analysis and compliance checks.

The plugin works with BlackRock, Charles Schwab, Addepar, Envestnet, iCapital, Orion, Wealthbox, Wealth.com and Zocks. Advisors choose which of these to connect during guided setup, so an owner who uses Charles Schwab, Wealthbox and Zocks can pick those three.